**Cache point locations**

Cache points, the `cachePoint` parts that tell Claude on Amazon Bedrock what to store for prompt caching, are not restricted to user messages. They can also be added to system prompts and to tool definitions. Those two locations are the most common caching opportunities and the most valuable ones, because system prompts and tool lists rarely change between requests.